# How to send a first browser use request in Python

The browser use tool lets Claude operate webpages in a browser that your application controls. Turning it on takes a single addition to a Messages API request: an entry in `tools` whose type is `browser_toolset_20260801`. Leave `name` out of that entry.

```python
client = anthropic.Anthropic()

response = client.messages.create(
    model="claude-opus-5-6",
    max_tokens=2048,
    tools=[{"type": "browser_toolset_20260801"}],
    messages=[
        {
            "role": "user",
            "content": "Open example.com/docs and tell me how to get started.",
        }
    ],
)
print(response)
```

When Claude calls the tool, the response has `stop_reason: "tool_use"` and contains one or more `tool_use` blocks. In each block, `name` identifies the member tool (an individual tool within the toolset), and `toolset_name` is `"browser"`:

```json
{
  "type": "tool_use",
  "id": "toolu_01NRLabsLyVHZPKxbKvkfSMn",
  "name": "navigate",
  "toolset_name": "browser",
  "input": { "url": "https://example.com/docs" }
}
```

The example uses `claude-opus-5-6`. These model IDs all support the tool:

- Fable: `claude-fable-5-2`, `claude-fable-5-1`, `claude-fable-5`
- Mythos: `claude-mythos-5-2`, `claude-mythos-5-1`, `claude-mythos-5`
- Opus: `claude-opus-5-6`, `claude-opus-5-5`, `claude-opus-5`, `claude-opus-4-8`
- Sonnet: `claude-sonnet-5-6`, `claude-sonnet-5-5`, `claude-sonnet-5`
- Haiku: `claude-haiku-5-5`

A request like this one leaves the handling of tool calls to you. The recommended place to begin is instead the browser toolset class in the Python and TypeScript SDKs, which is in beta, or a partner's integration.